**Q: For a health check on MCP servers in my Python Agent SDK app, is it enough to handle "connected" and "failed"?**

No, there are five values. Each `McpServerStatus` entry that `ClaudeSDKClient.get_mcp_status()` returns under `mcpServers` always has a `name` and a `status`, and `status` is one of `"connected"`, `"failed"`, `"needs-auth"`, `"pending"` or `"disabled"`. A two-way check misses the last three. Note the hyphen in `"needs-auth"`.

```python
def not_connected(response):
    # response is the McpStatusResponse from get_mcp_status()
    return [
        (server["name"], server["status"])
        for server in response["mcpServers"]
        if server["status"] != "connected"
    ]
```

`name` and `status` are the only required keys on the entry, so you can index them directly. Every other `McpServerStatus` key is optional.